The Idira half is finished for a veterinary-supply store's reorder assistant, and its developer is clicking around the Claude Console looking for where to say "trust these tokens."

The place is the Workload identity page, `platform.claude.com/keys/workload-identity`. To connect an Idira Secure Workload Access (SWA) workload through Workload Identity Federation, click **Connect workload**, choose **New provider**, and then choose **Custom OIDC**.

Three resources are required, and the wizard creates them: a federation issuer, which registers the SWA issuer URL; a federation rule, which matches the workload's SPIFFE ID; and a service account, which the workload acts as. At the end, the wizard shows a test snippet whose IDs go into the workload's environment variables. A developer who prefers scripting can send the same values to the Admin API instead.